Up to 72 hours of retries replaced an immediate shutoff in Claude Code 2.1.274 (September 17, 2026) for the case where a routine owner's GitHub connection is missing: the run was skipped and the first failed check no longer turned the routine off. A paused subscription is a separate case. There the on-hold notice was reworded to say that you turn the routine back on yourself, dropping the promise of an automatic resume. Both changes applied to routines in Claude Code on the web.